**Containing an agent versus noticing an edit**

Two separate jobs arise when an agent runs unattended eval rounds on a Claude-powered app with `/claude-api hillclimb`. One is restraining an agent that has the same write access as the user, and that depends on how narrowly the allowlist for the runner command is scoped. The other is noticing that a hashed harness file differs from its approved state. The scaffold's tool for this second job, which offers detection and no additional boundary, is the harness-integrity gate.